Revoke one credential after setting up an MCP tunnel in Claude Enterprise behind a TLS-intercepting forward proxy. Such a proxy can read it, and its holder has the power to add or revoke a certificate authority (CA) on the tunnel. The risk grows if every connection is inspected: the proxy then also sees your tunnel hostnames and the connect token, and possessing both tokens allows impersonation of the tunnel stack's own proxy. The credential to revoke is the setup token.